Keeping a small set of everyday facts apart from a complete workplace knowledge base takes two storage places. The complete store is a subdirectory named `memory/`, termed deep memory. The everyday set is termed working memory or the "hot cache", and it is a `CLAUDE.md` file that lives in the current working directory. This two-tier arrangement is the design of the memory-management skill, part of the productivity plugin in Anthropic's anthropics/knowledge-work-plugins repository.